**Which page handles workspace membership in the Claude Console? I expected it under the workspace itself.**

Use the Members page at `platform.claude.com/settings/members`. Click **Add to workspace**, then make three selections: the workspace, the organization member you're adding, and the workspace role they should have, for example Workspace Developer. Click **Add to workspace** a second time to confirm.

Workspace Billing can't be assigned manually; it's inherited from the organization billing role. Also, these steps don't apply on Claude Platform on AWS or Claude Models on Google Cloud (Anthropic managed), where cloud IAM controls access and members aren't assigned.